**Upgrade ladder: carrying a C# request from Opus 4.6 up to Claude Opus 5.6**

Each rung lists what changes for the `Thinking` property of `MessageCreateParams` in the Anthropic C# SDK. Thinking is the model's reasoning before its answer. Adaptive thinking (`ThinkingConfigAdaptive`) lets Claude choose when and how much to reason.

**Rung 1: Opus 4.6.** A token budget, `new ThinkingConfigEnabled { BudgetTokens = N }`, is deprecated here, as it is on Sonnet 4.6. Replace it with `ThinkingConfigAdaptive` before climbing further.

**Rung 2: Opus 4.7 and Opus 4.8.** The budget mode is removed from Opus 4.7 onward, and sending it returns a 400. Fable / Mythos 5/5.1/5.2 and Sonnet 5+ reject it too, and adaptive thinking is the replacement on all of them. On Opus 4.7 and 4.8, a request that left `Thinking` out got no thinking.

**Rung 3: Claude Opus 5.** The meaning of an absent `Thinking` property flips: it now runs adaptive thinking, just as `ThinkingConfigAdaptive` would. Requests that relied on omission to skip reasoning need review. `OutputConfig.Effort` defaults to `high` on this model. `ThinkingConfigDisabled` works only with effort `high` or lower, and combining it with `xhigh` or `max` returns a 400.

**Rung 4: Claude Opus 5.5 and Claude Opus 5.6.** The off switch is gone. `ThinkingConfigDisabled` returns a 400 whatever the effort, and so does a thinking budget. Claude Sonnet 5.6 follows the same rules. Thinking depth on these three models is controlled with `OutputConfig.Effort`, whose default is `medium`. A request that never set effort therefore moves from `high` on Claude Opus 5 to `medium` on this rung.